At an architecture firm, reviewers join a browser call to look at drawings that a colleague shares from their desktop. Omar, the firm's web developer, has the cameras showing but needs a place where shared screens appear.

With `@zoom/videosdk-react`, the `useScreenShareUsers()` hook returns the users currently sharing their screen, given as user IDs. The Zoom plugin's React Hooks reference renders each ID with a `ScreenSharePlayerComponent` and places them inside `ScreenShareContainerComponent`, which it marks as the required container for screen share players.

```tsx
const screenshareusers = useScreenShareUsers();

<ScreenShareContainerComponent style={{ width: '100%', height: '400px' }}>
  {screenshareusers.map(userId => (
    <ScreenSharePlayerComponent key={userId} userId={userId} />
  ))}
</ScreenShareContainerComponent>
```

Since each item is already an ID, Omar passes it directly as both the `key` and the `userId` prop.